A product manager hears that coding agents can now investigate a problem at length before building anything, and asks what changed to make that practical at a real company. For Garner Health, the answer was auto mode in Claude Code, where a classifier evaluates each action and blocks potentially harmful ones instead of asking someone to approve every command. Evan Magnussen, Garner's platform engineering manager, noted in Anthropic's August 7, 2026 article "Running auto mode in production" that the research-heavy stages of Garner's standardized software development lifecycle weren't possible before auto mode. He described earlier permission management as a tedious cycle of hand-curating approved command lists and watching piped commands get rejected. In the lifecycle now, the agent explores context and pressure-tests its assumptions before implementation, pausing only for context it can't find itself.